**Counting the calls in a response before pausing**

Code that decides whether to delay its answer to `wait` has to look beyond the application's own tools. Suppose a response on the Claude Messages API contains `wait` and one more call that is still without a result, made to a server tool or through the MCP connector. Waiting now would push back that call's first result, since every call of the response is answered by one message. Under async tools, such a server tool call or MCP connector call is treated as another tool call, and the application shouldn't hold `wait`.